**Our old habit is to pin an issuer's public keys in config so nothing changes underneath us. Same for `anthropic_federation_issuer`?**

Drop that habit here. Keys written inline in the issuer's `jwks` attribute rotate only when you change the Terraform configuration, so avoid setting them. For Workload Identity Federation on the Claude API, let the issuer (the service that signs your workloads' identity tokens) find its signing keys through OIDC discovery.

With Anthropic's Terraform provider, the GitHub Actions issuer below sets no `jwks`, and its signing keys come from discovery:

```hcl
resource "anthropic_federation_issuer" "github" {
  name       = "github-actions"
  issuer_url = "https://token.actions.githubusercontent.com"
}
```